A page of the core Model Context Protocol specification, such as the authorization page pointing to ext-auth extensions, is allowed to mention related extensions on two terms: it MUST present them clearly as optional extensions, and it SHOULD link to them instead of copying their text. A new page linking to the extension specifications was also planned, at modelcontextprotocol.io/extensions. Both come from the Spec Recommendation part of SEP-2133, the MCP proposal created 2025-01-21 that has since reached Final status.